An associate assembling materials to win a sale assignment from a furniture maker wants to know which files he will have in hand once the research on acquirers is finished, so he can plan the pitch around them.

The buyer-list skill in the Investment Banking plugin of Anthropic's anthropics/financial-services repository produces two deliverables in its sixth and final step. The first is an Excel workbook. It contains a strategic buyers tab and a financial sponsors tab, each sorted by tier, the skill's ranking of buyers by outreach priority. The workbook also holds contact mapping for Tier 1, the buyers contacted first, and summary statistics giving total buyers by tier and by type. The second deliverable is a one-page buyer universe summary meant for the engagement letter or pitch, which is the piece the associate needs.